**Resetting a Bundle's write access list to nothing**

To strip every listed write grant from a Claude Tag Bundle, pass an empty list:

```json
{"repositories": []}
```

Go code expresses this as `[]string{}`, Java as `List.of()`, and the CLI as `--repository '[]'`; the CLI counterpart for read-only entries is `--read-only-repository '[]'`. A JSON `null` clears the list as well. Claude may keep some access afterward, for example through another Bundle, unlisted grants, or files a running session already copied. The request is Update Bundle Repositories in the Claude Tag API, which is in beta and restricted to Claude Enterprise organizations.